**Q: What breaks if we revoke a CA on our Claude Enterprise MCP tunnel that something still uses, and how do I avoid that?**

Requests fail immediately on every install still using that certificate authority (CA). They keep failing until an Owner adds the CA again or you replace it.

To avoid this, begin with an inventory. Print the CA fingerprint for each install of the tunnel, counting stopped installs and any that share a cluster or host. On Helm, use each install's own name and cluster context. On Docker Compose, use each install's own deployment directory. An added host uses the CA of its first host. Revoke only after finding that no install uses the CA. For research preview tunnels in claude.ai, this applies on release 3.0.0 or later.